A concert venue's developer pastes notes into a spreadsheet after each weekly seating-plan job: planned time, agent revision, which schedule it belonged to. Entries get skipped, and the sheet drifts out of date.

All of those details already exist in Claude Managed Agents (beta). Whenever a scheduled deployment tries to start a session, it writes a deployment run record. This excerpt shows the identifying fields:

```json
{
  "type": "deployment_run",
  "id": "drun_01abc124",
  "deployment_id": "depl_01xyz",
  "trigger_context": { "type": "schedule", "scheduled_at": "2026-05-09T00:00:00Z" },
  "agent": { "type": "agent", "id": "agent_01ghi789", "version": 3 },
  "created_at": "2026-05-09T00:00:01Z"
}
```

The `deployment_id` ties the run to its deployment, and `agent` gives the agent's ID and version. What triggered the run appears in `trigger_context`, here the schedule together with its `scheduled_at` time, while `created_at` shows when the record was created. The venue can fill its sheet from these records.